**Letting a Slack channel follow its parent's Claude version**

An admin who wants a Slack channel to take its Claude version from the level above, instead of carrying its own value, has one condition to check first: the workspace, or the **Slack** page above the workspace, must be on **New**, meaning Claude Tag. Only then does the **Inherit** choice in the **Claude Tag version** setting work. When an inheriting channel is stuck on **Legacy (disabled)**, the retired earlier Claude in Slack, the remedy is to set its workspace's page to **New** on the **Advanced** tab. Team plan organizations with the single **Respond in channels** switch have no such controls.